**Our analysts use Claude to dig through sales numbers, and the engineers use it for code. Which account-use answer fits when we link our Google Cloud project to Anthropic?**

Pick **Internal use**. In Anthropic's Verification Portal, where you link a cloud account to your Anthropic organization, that option covers assistants, coding help, or data analysis for you or your team. Your analysts' work is data analysis and your engineers' work is coding help, so both match.

The other option, **Customer use**, describes a product or service that people outside your business use. If you also run something like that, put it in a separate account from the team's work. The portal can ask this question for AWS accounts as well as Google Cloud projects.